A foreground task blocks the tool call that launched it until the task either finishes or moves to the background. In the TypeScript Agent SDK, v0.3.238 and later say which mode applies to `"local_agent"` and `"local_bash"` tasks when `task_started` arrives. Claude Code runs every resumed subagent in the background, so those always show `true`. If a foreground task is backgrounded afterward, the changed value comes in a `task_updated` message instead of another `task_started`. The boolean that carries this state is `is_backgrounded`.

```typescript
if (message.type === "system" && message.subtype === "task_updated") {
  if (message.patch.is_backgrounded) {
    console.log(message.task_id, "moved to the background");
  }
}
```